The coordinator of a community theatre is writing a one-page guide for volunteers who will use Claude to plan productions. She has added a memory plugin and needs to tell them what abilities come with it and what each one is called.

The CoSens plugin for Claude includes four skills, each covering one kind of task: document, recall, remember and workflow. According to the Claude marketplace listing, document uploads authorized long files to cosens so they become searchable memory. Recall retrieves durable project, user and decision context before substantial work. Remember saves short, confirmed-durable preferences, decisions, conventions and summaries. Workflow uses the CoSens RSI tools to reuse Recipes, which are learned from completed work, before a task and to learn reusable methods. Her guide can give one line to each of those four names.